Claude's multilingual capabilities let it hold conversations in over 200 languages. In a customer support setting, this removes the need for a separate chatbot for each supported language, and it removes the need for extensive translation processes for each one as well. Anthropic's customer support agent guide lists scalable multilingual support as a consideration for choosing Claude over other large language models (LLMs).